**Deep-fetch inclusion in discover-brand triage**

Triage in the discover-brand skill of Brand Voice, Tribe AI's plugin for Claude Cowork, selects the top 5-15 sources for deep fetch, the stage where material is fully retrieved and analyzed. Four criteria govern inclusion. Anything with a ranked score above 0.5 qualifies. Every AUTHORITATIVE source, meaning official brand documentation, is included regardless of score. At least one source per category is included if available, and this rule overrides the score threshold. At least one source per platform is also included if available.